A platform engineer named Tobias maintains a pipeline that publishes Plugins for his Claude Enterprise organization. He plans a nightly step that wipes anything the pipeline didn't publish itself, on the theory that the leftovers are junk.

That rule is unsafe with the Plugins API's Delete Plugin endpoint, `DELETE /v1/organizations/plugins/{plugin_id}`. The endpoint reaches Plugins owned by the organization and Plugins owned by individual members, even members who have already left the organization. A Plugin that his pipeline never created may well have been added in claude.ai by a member or by an administrator, so "not mine" is no reason to delete it.

The same reach helps in another case: when a colleague departs and leaves a Plugin behind, Tobias can still remove it with this endpoint. Deletion is permanent and covers every version, so he should confirm each Plugin is unwanted first.